**Our platform team built an approved VM image and an approved container image for Claude Code. How do we make sure people use them?**

It takes two steps, and both happen outside Claude Code. First, distribute Claude Code through the approved image. Second, use your organization's device management or software allowlisting tools to prevent anyone from installing it outside that image. The method is the same for custom containers and for virtual machines.

Claude Code itself won't enforce the use of a container or VM. The one sandboxing approach it enforces is the built-in Bash sandbox, whose `sandbox` settings keys administrators deliver through managed settings.